**Stepping an MCP load test by calls in flight or by calls per second**

A level such as `50` in a multi-stage MCP Inspector load test can mean 50 calls in flight or 50 calls started each second. Unless told otherwise the Inspector reads it as calls in flight, and since the stages set that number, passing `--load-concurrency` is rejected. Under the per-second reading the stages set the rate, so `--load-rate` is the rejected flag, and `--load-concurrency` sizes a fixed worker pool. The choice is made with `--load-step-by`, whose values are `concurrency` and `rate`.